**What to do next when a streamed tool call is unsafe to run**

Four recovery actions cover a Claude API response whose eagerly streamed tool input (`eager_input_streaming: true`) ended on a stop reason other than `tool_use`. Raising the output limit and retrying answers `max_tokens`. Cutting the conversation down answers `model_context_window_exceeded`. Carrying on with the turn while executing nothing answers `pause_turn`. Halting is correct for both `refusal` and `schema_enforcement_failed`. In all of these cases the tool stays unexecuted, since its `tool_use` block may have been cut off mid-input.